**GitHub access through the Managed Agents API: header, models and platforms**

GitHub access lets an agent in Claude Managed Agents mount repositories in its session sandbox and connect to the GitHub MCP server for making pull requests. Its status is beta on every model. The required beta header is `managed-agents-2026-04-01`. The Managed Agents API offers it on three platforms: the Claude API, Claude Platform on AWS, and Claude Models on Google Cloud (Anthropic managed).